The category pages of a bookshop's StoreConnect site have become slow, and Dmitri, the developer on call, would like measurements before he changes anything. He needs to see where the time goes and then find out what can be made cheaper.

Both halves of that job fall under `storeconnect-debug-performance`, a skill in the StoreConnect Agent Skills plugin for Claude. Its purpose is to instrument and speed up StoreConnect Liquid, the template code behind the storefront. On the measuring side, it covers the web Console, the debug and timer tags, and drop and record introspection, meaning a look inside the data that a template reads. On the speed side, it covers cache key design and invalidation as well as collection and pagination cost. That last topic suits Dmitri's case, since his slow pages are long product lists split across pages.